**Q: When Claude filters web search hits with its own code, can I trace which code run triggered a given search?**

Yes, through the `caller` field. The behavior you describe is dynamic filtering: Claude writes and runs code that trims search results before they reach the context window. A Messages API response for such a search includes the code execution tool's result blocks, and every nested `server_tool_use` and `web_search_tool_result` pair has a `caller` field identifying the code execution call that made it.

Dynamic filtering needs `web_search_20260209` or a later tool version, with Claude 4.6 and later models or Claude Mythos Preview. Microsoft Foundry and Claude Models on Google Cloud (Google managed) offer only `web_search_20250305`, without dynamic filtering. On `web_search_20260318` and later, `"response_inclusion": "excluded"` drops the nested pairs that a completed code execution call in the same response consumed.